Lena, an identity engineer at a public health department, has just linked the department's identity provider to Claude for Government. Her usual way of checking such a connection is to ask a coworker to try logging in and report back.

The tenant setup wizard offers a direct check. On its Single sign-on step, Lena can use **Test sign-in** after connecting to confirm that the connection works.

She also needs to tell staff where to begin. With single sign-on connected, people start from a Claude app or from the web portal, and Claude for Government forwards them to the department's identity provider from there. Her announcement can therefore tell employees to open a Claude app or the web portal and expect to be passed to the provider.